Docker Compose and Helm name the two setup paths for a new install of the MCP tunnel stack in Claude Enterprise. Docker Compose deploys the stack on a Linux host. The Helm path covers more tools than its name suggests, since it also serves Argo CD, `kubectl apply` and Kustomize. Whichever path you take for a new install, follow its steps from the start.